Planning Opportunities is section 5 of the pre-meeting template in Anthropic's Claude for Financial Advisors plugin. It opens with a checklist of seven items: rebalance, tax-loss harvesting, Roth conversion, RMD / QCD planning (required minimum distributions and qualified charitable distributions), 529 funding, beneficiary and estate document review, and insurance / liability gaps. Each item appears as an unchecked box in the client review prep document produced by the `/pre-meeting` skill.